**Managing a dynamically scheduled `/loop` in Claude Code**

A dynamically scheduled `/loop` is a Claude Code loop started without an interval, so that Claude chooses the delay after each iteration. It appears in your scheduled task list, which means you can ask Claude to list it or to cancel it. It also has a limited life: the loop expires 30 days after it starts.